**From image file to the `data` string (Python)**

The `data` field of a base64 image block in a Claude API message takes the image as an encoded string. Producing it in Python takes three moves: read the file as binary, encode what was read, and decode the output as UTF-8 text. After `import base64`, the encoding is done by `base64.standard_b64encode`.

```python
import base64

with open("image.png", "rb") as f:
    image_bytes = base64.standard_b64encode(f.read()).decode("utf-8")

source = {"type": "base64", "media_type": "image/png", "data": image_bytes}
```